**Does `publicInternet` mode skip the sandbox's network self-test?**

*I figured the startup checks only mattered for locked-down setups. We run self-hosted Claude Managed Agents on Kubernetes with open internet egress.*

They run in your setup too. Each sandbox tries to connect to addresses that should be blocked, and it doesn't start if a connection succeeds. Two targets are tested in every `egress.mode`, including `publicInternet`: the cluster's API Service and cloud metadata services.

What changes with the mode is the length of the list. In `closed` and `gateway` modes, a sandbox additionally tests internet addresses and DNS addresses. If you later move to one of those narrower modes, expect sandboxes to refuse to start wherever those extra addresses remain reachable.